**`claude_code.hook_registered`**

`claude_code.hook_registered` is an OpenTelemetry log event that Claude Code sends to an organization's collector, one for each hook. Its attributes include `hook_source`, `hook_event` and `hook_type`, and a `hook_source` of `policySettings` means that Claude Code loaded a managed hook. Listing the `host.name` values of those events, filtered to the hook's `hook_event`, gives the computers that have the hook. The event omits the hook's program. Since a hook from the computer's own managed settings also reports `policySettings`, the event can't separate it from one delivered by the Enterprise Admin Console.